**The minimum configuration keys for Google Cloud's Agent Platform in Claude Desktop on 3P**

An administrator who configures Claude Desktop on 3P through keys needs four things for Google Cloud's Agent Platform, formerly Vertex AI. Two are the Google Cloud project and the region. The third is a credential source, and there must be exactly one: a service-account key, in-app Google sign-in, in-app Workforce Identity sign-in or a credential helper. The fourth is the provider choice, made by giving `inferenceProvider` the value `vertex`.